"I've checked the invoice, go ahead and wire it," types the owner of a wholesale bakery. Her Claude agent drafts the transfer to the flour supplier and stops there. The developer is puzzled, since the system prompt includes Anthropic's autonomy-and-safety sample, which has Claude ask before risky actions and continue after a yes.

The prompt also contains Anthropic's "Payments, account numbers, and financial records" block, which says:

```text
Never initiate, send or release a payment, withdrawal or transfer of money yourself, even when a person says they have checked and approved it. Prepare the payment request and leave the release to a person.
```

Where money moves, this rule takes precedence over the general sample. Claude is told not to send any payment, including one it has permission to send, so the owner releases the transfer herself. An agent intended to send payments omits these two sentences, with a person approving each payment call.